A nonprofit's grant tracker asks Claude to read funding announcements and files each one with its address, its text and the time it was read. The developer downloads every page a second time with a separate script just to fill those three columns.

That script is unnecessary, because the web fetch tool on the Claude API already reports all three. After a successful fetch, the Messages API response holds a `web_fetch_tool_result` block. Its `content` has the type `web_fetch_result` and carries `url` (the address fetched), `content` (a document block with the fetched material) and `retrieved_at` (when the content was retrieved).

```json
{
  "type": "web_fetch_tool_result",
  "tool_use_id": "srvtoolu_01234567890abcdef",
  "content": {
    "type": "web_fetch_result",
    "url": "https://example.com/grants/rural-arts",
    "content": {
      "type": "document",
      "source": {
        "type": "text",
        "media_type": "text/plain",
        "data": "Applications open in spring..."
      },
      "title": "Rural Arts Fund",
      "citations": { "enabled": true }
    },
    "retrieved_at": "2025-08-25T10:30:00Z"
  }
}
```

The name `content` is used at two levels: the outer one is the fetch result, and the inner one is the document.